Automatic approval is one way a spend limit increase request can be resolved, as reported by the Claude API's beta request object through the `resolution` variant `BetaSpendLimitIncreaseRequestAutoApprovalResolution`. It happens under the organization's auto-approval setting. The member's per-user limit for the request's `period` goes up by a fixed amount, and the raise covers the rest of that period. As long as the raise is in place, the `auto_raise` field on that spend limit tells when it expires.